The DocSend connector, which links Dropbox DocSend to Claude, names M&A and due diligence as one of the workflows it supports. In that workflow a user can have Claude create and manage data rooms, add content, grant or update access, and create secure links. The user can also review buyer activity and identify the most engaged parties.